**Q: I only use `httpx` event hooks around my Anthropic client, nothing fancy like a custom transport. Does the 1.x upgrade affect me?**

Yes. Version 1.x of the `anthropic` Python SDK runs its HTTP layer on `httpx2`, the maintained fork of `httpx`. Every `httpx` object you pass to the SDK or receive from it has to come from `httpx2`. Event hooks are covered by that rule, along with custom transports and auth flows.

Look at type names too: `Transport`, `AsyncTransport` and `ProxiesTypes` are replaced by their `httpx2` names.

`httpx` usage unrelated to the SDK can stay as it is. Should you prefer not to edit imports, the project owner can opt for `httpx2.alias_httpx()` at the top of the application entry point.